Claude Desktop v1.37937.1, released on 2026-08-25, updated the Claude Code CLI (command-line interface) bundled with the app to version 2.1.246. The update was recorded in the General notes of the release. Cowork had no user-facing changes in that version, which carried the same date as v1.37937.0.